GetYourGuide advertises expert-guided tours in its plugin listing in the Claude marketplace on claude.com. Four cities are named as examples, namely Paris, Dubai, New York and Berlin, and the listing adds "and beyond" to signal that others are covered too. According to the listing, these tours come with insider access and flexible booking options.